**Which SKILL.md field has a 64-character limit?**

A cap of 64 characters and an alphabet restricted to lowercase letters, numbers and hyphens apply to the identifier of an Agent Skill. Capital letters, spaces and underscores fall outside that allowed set. The identifier should be the same as the skill's directory name, so a skill in a directory called `codebase-onboarding` should carry that same value. This identifier goes in the `name` field of the SKILL.md frontmatter, which every skill must include.